**`InstructionsLoaded`, `agent_id`, `agent_type` and `worktree` in Claude Code hooks**

`InstructionsLoaded` is a hook event added in Claude Code 2.1.69 that fires when CLAUDE.md or `.claude/rules/*.md` files are loaded into context. The release also added two fields to hook events: `agent_id`, for subagents, and `agent_type`, for subagents and for `--agent`. Status line hook commands received a `worktree` field holding the name, path, branch and original repo directory when running in a `--worktree` session.